**Why windows disappear while Claude works**

If your other apps vanish from view while Claude operates your Mac from the Claude Code CLI, Claude has full control of the screen through computer use. Hiding them restricts Claude's interaction to the apps you allowed. You don't have to reopen anything, since they come back on their own at the end of Claude's turn. Throughout, your terminal remains on screen so you can follow progress. The approval prompt shows in advance how many other apps will be hidden. Team and Enterprise plans have this feature in public beta, and Pro, Max, and Ultra plans include it.